**I want to tack "elapsed: 40s" onto my tool results so Claude hurries up. Any catch?**

One needs checking first. Some Claude models read harness text, meaning text your application's loop adds, as a possible prompt injection when it sits inside a tool result or straight after one. Prompt injection is untrusted content trying to give the model instructions. Because the behavior varies by model, read Anthropic's migration notes for your target model before adding any signal the model sees, including elapsed time or a last-call message. For the clock, the preferred placement on the Claude API is a new message: a mid-conversation system message, where the model accepts one.